**Q: Our sales playbook isn't a style guide, but people use it daily. I assume Brand Voice's discovery ranks it fairly high, just below official guidelines?**

Yes. In the discover-brand skill of Tribe AI's Brand Voice plugin, a sales playbook with messaging guidance falls into the OPERATIONAL category, whose trust weight of 0.8 is second only to the 1.0 given to AUTHORITATIVE (official, approved) documents. OPERATIONAL means the brand applied in practice: material showing how guidelines turn up in real content. Other signals of the category are templates that teams actively use, email sequences with an established tone, and presentation templates with brand messaging. "Enterprise Sales Playbook" and "Cold Email Templates Q4 2024" are among the listed examples.